**`anthropic.claude-opus-5-5` versus `claude-opus-5-5`**

`anthropic.claude-opus-5-5` is the value that goes in the `model` field of Anthropic's example request to the beta count_tokens endpoint on Amazon Bedrock. It is the ID `claude-opus-5-5` with `anthropic.` added in front. The matching examples for three other platforms, namely Claude Platform on AWS, Google Cloud (Anthropic managed) and Microsoft Foundry, write the ID with no prefix.

Amazon Bedrock:

```json
{"model": "anthropic.claude-opus-5-5"}
```

Claude Platform on AWS, Google Cloud (Anthropic managed), Microsoft Foundry:

```json
{"model": "claude-opus-5-5"}
```